**AWS shop here. I count three ways to reach Claude, and I'd like the one closest to the Claude API for image work. Which?**

Claude Platform on AWS. Its vision availability matches the Claude API's: the Messages API and Claude Managed Agents, all models, and no platform-specific restriction noted on image sources or sizes.

The other two are Amazon Bedrock and Amazon Bedrock (bedrock-runtime). Both support vision for all models, and both accept only base64 image sources, not URLs or Files API `file_id` references. In the Messages API they also cap each image at 5 MB, measured base64-encoded, and allow a lower total request size. They differ on agents: Amazon Bedrock lists Managed Agents vision (base64 sources only), while bedrock-runtime lists just the Messages API.